Lena, a statistics lecturer, used to create an empty scratch directory each time she wanted Claude to try out a quick script. Her university runs Claude Desktop as a third-party (3P) deployment.

A Code session with no folder removes that chore. Claude Desktop v7.37095.0 (2026-11-24) added these sessions for third-party deployments, and the app makes a private folder for the session. The release also added a warning, shown before a session with no folder is deleted, that names the files that would be lost with it.

Timing depends on who deletes the session. When Lena deletes it, the app deletes the folder and its files usually a week or more later, even if the retention setting `codeSessionRetentionDays` is shorter. When that setting deletes the session, the app usually deletes them at once. Lena should copy out any script she wants to keep.